**What happens if there's a `project.json` in my clinical-trial-forecast uploads folder?**

If it sits at the top of `uploads/`, it replaces the run's setup step. The `uploads/` folder is where you place the ClinicalTrials.gov records and documents that the clinical-trial-forecast skill, from Anthropic's anthropics/life-sciences repository, works from. The skill's README mentions `project.json` under its safety warning that text in your files can steer the agents, next to the advice to use sources you trust and to check claims against their sources. So a file with that name in that location is one of the ways supplied files can change how a run goes, and you should know whether one is there before you start.